**Q: I'm new to building with Claude on Amazon Bedrock and keep seeing the word "tools." What are they actually for?**

Tools let Claude access information from the outside world. They form a bridge between Claude and external data sources, such as a weather API that reports live conditions. On its own, Claude can draw only on what it was trained on. With tool use, you tell Claude how extra data can be obtained, Claude asks your server for the specific data it needs, and your server fetches that data and returns it. Claude then writes an answer that uses the outside information. Add tools when your application's questions depend on facts that sit beyond Claude's training data.